# How pinning works for Claude Enterprise plugins

A plugin is a package that extends Claude for an organization's members. Every upload creates an immutable version, and the Plugins API, which is available to Claude Enterprise organizations only, tracks two pointers: `latest_version_id` for the newest version and `served_version_id` for the one members receive. A pin stops the served version from simply following the newest one.

Three actions pin an organization-owned plugin, so that `served_version_pinned` reads `true`:

- A caller selects a version with `POST /v1/organizations/plugins/{plugin_id}`.
- An administrator selects a version in claude.ai.
- A member or an administrator publishes a version into the plugin, and the publish goes through.

There is no way to unpin. Repeating any of the three actions pins the plugin again, either to the same version or to a different one.

Once the plugin is pinned, a version that arrives through the API or a Git synchronization is stored and moves `latest_version_id` forward, but members do not get it until someone chooses it. A release pipeline uses this gap to upload a build, test it and then promote it.

Versions that an administrator saves in claude.ai follow a separate rule with two inputs:

| Pin last set | Newest version before the save | Outcome for the saved version |
| --- | --- | --- |
| Through the API | Any | Stored, not served until chosen |
| In claude.ai | The served version, or one waiting for its content scan | Might be served with nobody choosing it; `served_version_pinned` stays `true` |
| In claude.ai | Some other version, such as an unserved upload | Stored, not served until chosen |

One date affects the first column. A pin made through the API before November 8, 2026, should be treated as a claude.ai pin. Setting the desired served version through the API replaces it.